**How many platform special cases does a token-count wrapper need?**

*I maintain an internal library that sizes Claude prompts across several clouds. Do I need a model allowlist for every platform?*

For model coverage, only one platform needs its own list. Among the platforms offering token counting (measuring a message's tokens before sending it), Amazon Bedrock (bedrock-runtime) alone is limited: it covers Claude Opus 4.6, Claude Opus 4.5, Claude Sonnet 4.6 and Claude Haiku 4.5, through Amazon Bedrock's `CountTokens` API.

Six platforms support it for the Messages API on all models:

- Claude API
- Amazon Bedrock
- Claude Platform on AWS
- Claude Models on Google Cloud (Anthropic managed)
- Claude Models on Google Cloud (Google managed)
- Microsoft Foundry

Separately, token counting is not available in Managed Agents.